A data room of 2,000 documents with about 30 that matter for the deal is the example Anthropic's corporate-legal plugin uses to show why one of its skills exists. When a user asks "what's in the VDR" (the virtual data room), requests a "diligence review", says "review the data room" or "extract issues from [folder]", or points at VDR documents, the skill meant to respond is diligence-issue-extraction, found in the claude-for-legal GitHub repository.